`source_type` is a read-only String attribute of the `anthropic_rbac_group` resource in the Anthropic Terraform provider. It records how the RBAC (role-based access control) Group was created and has two available values. `"direct"` marks a group created directly, for example in the organization's admin settings, while `"scim"` marks a group provisioned by the identity provider.